"Check the result," the last of the migration steps for `limited` cloud sandboxes in Claude Managed Agents (beta), repeats the first credential search and confirms two things: no sandbox code makes a call from your list of calls to move, and no API key from another organization remains. It does not confirm that Claude keys are gone. Keys owned by the organization that runs the session, or by its trusted organizations, are left in place by the steps and may still be present. Clearing them, including from vaults, is a separate job.